`distinct_conversation_skill_used_count` and `distinct_session_skill_used_count` are per-surface measures in the Claude API's Get Skill Usage response. `chat_metrics` uses the first, counting conversations. `claude_code_metrics` and `cowork_metrics` each use the second, counting sessions:

```json
"chat_metrics": {
  "distinct_conversation_skill_used_count": 0
},
"claude_code_metrics": {
  "distinct_session_skill_used_count": 0
},
"cowork_metrics": {
  "distinct_session_skill_used_count": 0
}
```

These objects appear in rows from `GET /v1/organizations/analytics/skills`, which is available on a Claude Enterprise plan with an API key that has the `read:analytics` scope.